**Q: We're on the Claude Team plan and I'd like three coworkers to try a plugin before the whole company gets it. I can't find any group option. What do I do?**

Team plans have no group setting for plugin availability, but you can run a pilot through sharing. First make sure **User-created skills** or **Members can create plugins** is on. Then upload the plugin to your own account: open your plugins page at https://claude.ai/customize/plugins/yours and select **Add > Upload plugin**. Share it with the three coworkers as specific people; **Skill sharing** (or **Members can share plugins with each other**) under **Policy** controls whether members can share that way. When the pilot is finished, add the plugin for the organization and set its availability.